**How to set up an OpenTelemetry destination through the Claude Admin API**

In a Claude Console organization, the requests below are sensitive actions: Admin API requests that can change access, weaken protections, or move data. Prepare the credential first.

1. Get an access token with the `org:admin` scope. It is short-lived, which reduces the harm from a leak.
2. Remove any API key from the environment. With a key and a token both set, the SDK and the `ant` CLI send the key.

   ```bash
   unset ANTHROPIC_API_KEY
   ```

3. Add the destination with `POST /v1/organizations/telemetry_destinations`.
4. Put a workspace on it with `POST /v1/organizations/telemetry_destinations/{destination_id}/workspaces/{workspace_id}`.
5. Test it with `POST /v1/organizations/telemetry_destinations/{destination_id}/test`. Testing counts as a sensitive action too.

Later maintenance needs the same token. `POST` to `/v1/organizations/telemetry_destinations/{destination_id}` changes the destination and `DELETE` on that path deletes it. `DELETE` on the workspace path from step 4 takes the workspace off again.

If a step returns 403 with `api_key_sensitive_actions_disabled` in `error.details.error_code`, an API key went out with the request. Repeat step 2 and resend with the token.

Keep the token in use for two neighboring security settings, which are sensitive as well: a new IP allowlist goes to `POST /v1/organizations/ip_allowlist`, and the Compliance API is turned on or off at `POST /v1/organizations/compliance_settings`.